Lena, a bookkeeper, leaves Claude Duet for Mac open for weeks and suspects she is on an old version. Her account on the office Mac isn't an administrator.

The app downloads updates by itself and usually installs them when the user quits. To check immediately, she chooses Claude Duet > Check for Updates.

Because her account isn't an administrator and the app is in Applications, extra steps apply:

1. Click "Install Update" when asked.
2. Enter an administrator's password.
3. Click "Install and Relaunch" if asked.

If an alert reads "Can't update on this Mac," she follows the message in that alert. Where an organization manages updates, the person to ask is the admin.